Four questions define the logic of a workflow that a startup founder wants to automate. What triggers it? Which decision rules apply? What does the output look like? Where does that output go when the workflow is done? Founders in the Launch stage, the phase following the MVP, should answer these for each automation candidate after finishing an audit of their operational load, according to Anthropic's Founder's Playbook, which names Claude Cowork as the tool for designing this logic.